**Q: Our support staff live in the Claude Console. Can they confirm there that Anthropic said yes to a customer for Enterprise Frontier Safeguards?**

They can't. For Enterprise Frontier Safeguards (EFS), the Claude Console displays two labels, **Pending** and **Rejected**, and it has no label for an approved customer. Confirming an approval takes an API call: retrieve the customer's user profile and look at the `programs.efs` field.

```
GET /v1/user_profiles/{id}
```

Put the customer's user profile ID in place of `{id}`. In the C# and Go SDKs the field is spelled `Programs.Efs`. Your support staff will need someone, or some internal tool, to make that call and report the result, because the Console stays silent on approvals.